**When TypeScript got a client for Claude Platform on AWS**

TypeScript developers working with Claude Platform on AWS got a dedicated AWS client on 2026-05-11. That client shipped in version 0.3.0 of the AWS SDK package, found under `packages/aws-sdk` in the `anthropic-sdk-typescript` repository, where Anthropic keeps its TypeScript SDK. The groundwork came earlier: a release dated 2026-04-01, whose one feature was preparing the AWS package, carried the version number 0.2.0.